When a designer already knows how a page should look, the surest route with Claude Sonnet 5 is to write it all down. A brief might call for a cold monochrome atmosphere, a centered max-width container, an angular sans-serif, a hero section followed by a benefit grid, and button hovers using `transition: all 160ms ease out`, along with a corner radius and a hex palette. Claude Sonnet 5 follows details like these precisely, which is why specifying a concrete alternative reliably moves it off its default style.